The reason web fetch exists on Claude Platform is to augment Claude's context with live web content. Context is the material Claude has available while it works on a request. The web fetch tool adds to that material by fetching and reading content from specific URLs, so what is currently published at an address becomes something Claude can draw on in its response.